# Change plan: adding web search to a TypeScript extractor

**Current state.** A TypeScript service fills in company profiles with Claude Opus 5.6 and JSON outputs, the Claude API feature that holds Claude's reply to a schema given in `output_config.format`. It uses the SDK's parse helper:

```typescript
import { z } from "zod";
import { zodOutputFormat } from "@anthropic-ai/sdk/helpers/zod";

const CompanySchema = z.object({
  name: z.string(),
  industry: z.string()
});

const client = new Anthropic();

const response = await client.messages.parse({
  model: "claude-opus-5-6",
  max_tokens: 1024,
  messages: [
    { role: "user", content: "Profile this company: Acme builds garden tools." }
  ],
  output_config: { format: zodOutputFormat(CompanySchema) }
});

console.log(response.parsed_output);
```

**Proposed change.** Let Claude look up missing details with web search, which is a server tool.

**What must be rewritten**

1. Replace `client.messages.parse()` with `client.messages.create()` for requests that carry the tool. The TypeScript parse helper reads the first `text` block, and the Python helper does too, so a Python port would need the same edit.
2. Select the last `text` block and parse the JSON from there. Blocks ahead of it can hold text that Claude wrote around the search. They can also hold JSON, so a block that parses cleanly is not necessarily the final answer.

**What stays in the cost estimate**

The request still uses structured outputs, so Claude still receives the automatic system prompt that explains the output format. It adds a small number of input tokens, priced like those of any other system prompt.

The estimate should also avoid treating failed extractions as free. In the rare case when Claude can't match the schema, the request might be billed anyway.